**A teammate's Claude script shows progress notes, mine gets a validation error**

*I'm new here. I copied the `thinking` object from a colleague, and the Claude API answers me with this. What did I miss?*

```text
thinking.{type}.display: Input should be 'summarized', 'omitted'
```

Two things trigger this 400 `invalid_request_error`. The first is a `display` value that the API doesn't know, so check your copy for a typo. The second is `"updates"` in a request that lacks the `thinking-display-updates-2026-08-18` beta. Since your colleague sees progress updates, compare the betas that each of you sends. Add that beta if you want progress updates as well. If you don't need them, send one of the two values that the message lists, `"summarized"` or `"omitted"`.